**Egress rules for a browser toolset container (Anthropic Python SDK)**

Egress rules limit the outbound connections of the container that runs the browser for `browser_toolset_20260801`, the toolset used through `client.beta.messages`. Allow only the hosts the task needs. These rules are the backstop, because request interception in your driver does not see every request. The DevTools port needs protection too: an open one is unauthenticated full control of the browser and bypasses `url_policy`, `file_policy` and `confirm`. Let only the host that runs the model loop reach it.